A surgical quality coordinator spots a patient's weight reported as taken before surgery, although the chart shows it was measured two days after the operation. She asks how an AI system can be kept from making that mistake. Carta Healthcare's answer, described in Anthropic's April 8, 2026 article about its Lighthouse platform, is to incorporate patient-specific context at runtime so that Claude has a precise time boundary for each question. A pre-procedure weight must be documented before the specific procedure start time, so a weight recorded two days after the operation is inadmissible, even if it is the most recent one. Glucose works the same way: the prompt for pre-procedure glucose specifies the procedure start time and asks for the most recent glucose before that moment. Without that specificity, the article says, even a strong model works from incomplete information.